**My Claude API key is a service account key scoped to the whole organization. How do I say which workspace a request from my TypeScript code is for?**

Send the workspace ID in the `anthropic-workspace-id` request header. This applies when the key is a personal key or a service account key that is scoped to the organization, which matches your case. The header's value is the ID of the workspace you want the request to use.

The Anthropic TypeScript SDK (`@anthropic-ai/sdk`) has a per-request option for selecting the workspace, so the choice can be made on individual calls to the Claude API. The key itself is supplied as usual, through the client's `apiKey` option or the default `ANTHROPIC_API_KEY` environment variable.